**Why some `agent()` calls wait in a Claude Code workflow**

If a workflow issues 40 `agent()` calls, they do not all start together under default settings. Those that find no free slot sit in a queue until one opens. The ceiling is the default concurrency of a Claude Code workflow run: 16 simultaneous agents at most, and fewer than that when fewer CPUs are available to Claude Code. A different ceiling can be chosen with `CLAUDE_CODE_WORKFLOW_MAX_CONCURRENT_AGENTS`, which needs v2.1.269 or later.